All writes and no reads is the outcome when a cached span includes text that never repeats. Take a script that sends one long contract to the Claude API with a fresh question each time. Prompt caching keys an entry on the exact bytes up to the breakpoint, so a span that runs through the question is unique to its request and useless to the next one. The cause is a `cache_control` breakpoint set at the very end of the prompt. Moving it to the end of the contract text lets later requests read the entry.